**Q: Two of us edit the same Claude Managed Agents agent. How does versioning work, and can we avoid overwriting each other?**

A: An agent is created once and referenced by its ID from then on. Every update that changes the config mints a new version, with `version` starting at 1 and incrementing. A no-op update, one that changes nothing, returns the existing version. To protect against overwrites, pass the current `version` with the update. It acts as a concurrency guard, and a mismatch returns a 409. The field is optional, though: omit it and the update applies unconditionally, with the last write winning.